**A PHP service and a C# service log the same refusal field**

A company runs one Claude API integration in PHP and another in C#, and wants to know which prompts and which models lead to refusals. Both services should save the category and `model` every time a request is declined. The PHP code reads the category as `stopDetails.category`, the spelling Java also uses. The C# code reads `StopDetails.Category`, as Go does. Each is that SDK's form of `stop_details.category`.